**Report desktop usage to this organization** is a switch in the Enterprise Admin Console, on the **Telemetry & updates** page under **Desktop 3P** in **Organization settings**. While it's on, the console shows which developers have downloaded the organization's settings into Claude Code. The switch has a second effect: users' Claude Desktop apps report session, token, and estimated-cost counts to Anthropic.